# Briefing: a Python MCP server and how to check it

**Subject.** The Python path for a remote streamable-HTTP MCP (Model Context Protocol) server, as laid out by the `build-mcp-server` skill in the mcp-server-dev plugin of anthropics/claude-plugins-official.

**Framework.** FastMCP 3.x installs with `pip install fastmcp`. Below, `upstream_api` stands for the service being wrapped.

```python
from fastmcp import FastMCP

mcp = FastMCP(
    name="my-service",
    instructions="Prefer search_items before calling get_item directly — IDs aren't guessable.",
)

@mcp.tool(annotations={"readOnlyHint": True})
def search_items(query: str, limit: int = 10) -> list[dict]:
    """Search items by keyword. Returns up to `limit` matches ranked by relevance."""
    return upstream_api.search(query, limit)

if __name__ == "__main__":
    mcp.run(transport="http", host="0.0.0.0", port=3000)
```

**What FastMCP generates.** The type hints on the function become the tool's JSON schema, and the docstring serves as its description. The skill's advice is to keep that docstring short and focused on the action, since Claude's context window receives it verbatim.

**Manual checks.** The MCP Inspector works with any transport and lets a developer try tools interactively. Running `npx @modelcontextprotocol/inspector` brings up a UI at localhost:6274; the skill's instructions are to select "Streamable HTTP", paste `http://localhost:3000/mcp` and press Connect.

**Automated checks.** For CI and smoke tests, the Inspector's `--cli` mode runs without the UI. The first command lists the tools, and the second calls `search_items` with `query` set to `test`:

```bash
npx @modelcontextprotocol/inspector --cli http://localhost:3000/mcp \
  --transport http --method tools/list

npx @modelcontextprotocol/inspector --cli http://localhost:3000/mcp \
  --transport http --method tools/call --tool-name search_items --tool-arg query=test
```